The recorded old fingerprint joins the expected list in a Claude Enterprise MCP tunnel leak check because the proxy can use an old certificate authority (CA) that the fingerprint command doesn't print. With the Owner's help, add it in either of two cases. In one, a CA replacement failed or isn't finished, or a CA was lost, and a proxy, even on an added host, might still serve the old server certificate. In the other, an install that has ever connected to the tunnel prints nothing, or prints a fingerprint that an Owner doesn't find under **Certificates**.